For company, issue and vulnerability data in the Conviso Platform, an MCP (Model Context Protocol) client has several named tools to call. Companies are covered by `get_companies` and `get_company_info`. Issues have a pair, `get_issue` and `get_issues`, while `get_top_vulnerabilities` is the listed tool with vulnerabilities in its name. All five appear in the tool list of the Conviso MCP Server, a plugin in the Claude marketplace.